# How to revise a passage with Claude for Word and keep control of the result

These steps use Claude for Word, the Word add-in generally available on Pro, Max, Team, and Enterprise plans.

1. **Record your standing style rules.** Open Settings in the add-in sidebar and fill in the Instructions field, which holds preferences for every conversation in Word. It suits tone and style conventions such as "use formal tone" or "follow APA citation style", document structure preferences, and recurring context about your workflow. What you enter here affects Word only, because Excel and PowerPoint keep their own separate Instructions.

2. **Enter tracked changes mode.** In this mode, whatever Claude changes is recorded as a tracked revision rather than written over your text unmarked.

3. **Select the passage.** Highlight the text you want changed. Claude confines its edit to that selection and leaves the surrounding styles, numbering, and formatting intact.

4. **State the change.** Examples include "Tighten this paragraph and drop the passive voice" and "Simplify this section for a non-technical audience." The replacement text takes on the paragraph style, font, and numbering of the content around it.

5. **Review before you accept.** Open Word's native review pane, where your original wording appears as a deletion and Claude's wording as an insertion. Read every edit before accepting it.

6. **Revert if needed.** To take back an edit made in tracked changes mode, use Word's standard undo: Ctrl+Z on Windows or Cmd+Z on Mac.